**Different beta values on the first call and the retry**

Two teams maintain a news-summary app built on claude-sonnet-5-6. The request service sends `fallback-credit-2026-06-01`, while the newer retry service sends `fallback-credit-2026-07-01`. A reviewer worries that the mismatch will stop refused requests from being credited when they are resent to another model.

The mismatch is allowed. Fallback credit on Claude Platform (beta) needs one of four betas on the request that might be refused and one on the retry, and the two don't have to be the same:

- `fallback-credit-2026-07-01`
- `fallback-credit-2026-06-01`
- `server-side-fallback-2026-07-01`
- `server-side-fallback-2026-06-01`

Neither call can go without one. One value also has a platform limit: Claude Models on Google Cloud (Google managed) and Amazon Bedrock return a 400 error for `server-side-fallback-2026-07-01`, so a deployment there must pick one of the other three.